**Q: Last time I tried, Claude Code refused to resume a session that was still running in the background. Do I really have to wait for it?**

You don't anymore. Claude Code 2.1.285 (September 29, 2026) improved both `/resume` and `claude --resume` so that they opened a session running in the background instead of refusing. The release also handled prompts passed on the command line: one given together with the session ID was sent to the background session as its next turn.

```
claude --resume <id> "prompt"
```

Replace `<id>` with the session's ID and `"prompt"` with your message. If you still get a refusal, check with `claude --version` that you're on 2.1.285 or later.